A function that receives a stream and branches on its type needs to know how the caller opened it. With the `anthropic` Python SDK 1.x, a value that really is a raw `create(stream=True)` stream is tested against `anthropic.Stream`, or `AsyncStream` in async code. A value that came out of the `client.messages.stream()` helper is tested against the classes in `anthropic.lib.streaming`: `MessageStream` and `AsyncMessageStream`.

```python
from anthropic.lib.streaming import AsyncMessageStream, MessageStream

from_helper = isinstance(x, (MessageStream, AsyncMessageStream))
```